The following line asks for tighter answers with less background and fewer examples:

```text
Provide concise, focused responses. Skip non-essential context, and keep examples minimal.
```

It is one possible prompt addition for reducing output length on Claude Opus 4.8. Where a product relies on a specific style or amount of output, this kind of prompt tuning for verbosity might be necessary with that model.